**Q: So our platform team has this outbound proxy that helpfully injects `cache_control` into every model call. We're moving self-hosted Claude Managed Agents off 0.16.0 soon. Can we leave that on?**

Turn it off. When you upgrade self-hosted Claude Managed Agents from 0.16.0 or earlier, a proxy that adds `cache_control` to model calls is a known cause of failure: calls from the new release to your inference provider can fail because of it. Ask the platform team to disable the injection for this server's model calls.

While you're reviewing that proxy, check whether it also filters requests to the Claude API. If so, it has to allow the `anthropic-beta` header and the `thinking.block_binding` field, or model calls can fail for that reason as well.